**Create workspace** is the Claude Console button that starts a new Claude Platform workspace. It appears on the Workspaces page at `platform.claude.com/settings/workspaces`, and clicking it opens `platform.claude.com/settings/workspaces/new`. On that page, enter a workspace name and select a color, which serves for visual identification. Clicking **Create workspace** once more finalizes the workspace. Only organization admins can do this.